Claude Code is designed to work within limits that the user sets. Three mechanisms decide what it runs with the user's approval and what it runs without asking: permission modes, allow and deny rules, and hooks. Anthropic presents these controls on the Claude Code product page as the way a user defines the boundaries of the tool's actions.